**Writing a type for the response of `GET /v1/organizations/invites`. What are the top-level fields, and which can be null?**

The Claude API's List Invites endpoint returns an object with four fields:

- `data`: an array of `OrganizationInvite` objects
- `first_id`: a string or null, holding the first ID in `data`
- `last_id`: a string or null, holding the last ID in `data`
- `has_more`: a boolean

So the two ID fields, `first_id` and `last_id`, are the nullable ones. Note the exact meaning of `has_more`: it tells you whether more results exist in the requested page direction. When you page forward with `after_id` it describes what lies ahead, and when you page backward with `before_id` it describes what lies behind.